A contractor is asked to find savings in a library's catalogue-tagging job that calls the Claude API. Its cache already reads well, the responses are short, and nothing he examines promises much. He feels pressure to suggest something, perhaps a cheaper model, just to fill the report.

The `/claude-api cost-optimize` workflow has a defined result for this case. When no lever (cost-reducing technique) clears the ranking floor, the bar a lever must pass to be worth recommending, the changes deliverable is "no changes recommended". That counts as a successful outcome, and the report should say it plainly rather than manufacture a lever.

A forced model switch would be a tradeoff, exchanging cost for intelligence, and overshooting on a tradeoff costs quality. The contractor still delivers the cost profile and plan, including the levers skipped and why.